**`save-agent-proxy-key` on a Linux VM**

The `save-agent-proxy-key` script stores a new Agent Proxy key for Claude Code's self-hosted Agent Proxy on a Linux VM. During a replacement, the key is written to the existing key file. Start the script in your own terminal:

```bash
sudo -u agent-proxy bash /usr/local/sbin/save-agent-proxy-key
```

With the script running, issue the key and paste it when the script asks for it. The script then prints `Saved`. One case needs an extra step: if the old key was already wrong, expired, or revoked, restart the proxy next.